# Code review: a Workload Identity Federation rule that won't save

A pull request adds a federation rule for Workload Identity Federation (WIF), the feature that exchanges an identity provider's JWT for a short-lived Anthropic token. The draft sets no workspace field, and its `match` block, which decides the JWTs to accept, reads:

```json
{ "audience": "acme-ci" }
```

**Comment 1: `audience` cannot stand alone.** Anthropic rejects a block that contains only `audience`, just as it rejects an empty one. The restriction guards against a rule that takes every token from the issuer. Add `subject_prefix`, `claims` or `condition`. Keeping `audience` is fine: it passes when the `aud` claim contains exactly `acme-ci`, and for an array-valued `aud` any one exact element satisfies it.

**Comment 2: skip the proposed CEL fix.** The author suggested a `condition`, a Common Expression Language expression, of `claims.sub.startsWith("repo:acme-corp/")`. A static matcher says the same thing, and static matchers are preferred when they can express the constraint. CEL conditions are security boundaries, so one that accepts more inputs than intended grants more access than intended. This version uses a trailing `*` for the prefix test:

```json
{
  "subject_prefix": "repo:acme-corp/*",
  "audience": "acme-ci"
}
```

A JWT now has to pass both matchers, because every populated matcher must be satisfied.

**Comment 3: choose a workspace.** Creation requires either `workspace_id` or `applies_to_all_workspaces: true`, and the second enables the rule across every workspace in the organization. This job uses one workspace, so give its `wrkspc_...` ID. That workspace's quota, billing and rate limits will apply to the minted tokens. Confirm that it is in the same organization and that the target service account is a member.